**Q: The Cookbook's `evaluate` function has a `batch_size` argument. I assume that's how many tickets get packed into one prompt?**

No, it sets concurrency. In the Claude Cookbook guide "Classification with Claude" (May 19, 2024), the Python function `evaluate(X, y, classifier, batch_size)` calls the classifier once per test example and runs those calls concurrently for speed. The `batch_size` parameter controls how many concurrent API requests are made, and it becomes the `max_workers` value of a thread pool. If you omit it, it defaults to the constant `MAXIMUM_CONCURRENT_REQUESTS`:

```python
def evaluate(X, y, classifier, batch_size=MAXIMUM_CONCURRENT_REQUESTS):
    ...

evaluate(X_test, y_test, random_classifier)
```

`X` is the list of ticket texts, `y` is the list of expected labels, and `classifier` is a function that takes one text and returns a label. Once all predictions are in, `evaluate` calculates accuracy metrics and generates a confusion matrix.